**Finding polling details for a federation issuer**

A count of consecutive failures, a last-fetched time and a next-poll time are grouped together on the federation issuer in the Claude API's example listing. Their field names are `consecutive_failures` (0 in the sample), `last_fetched_at` and `next_poll_at`. All three are nested rather than placed at the issuer's top level, and the object that holds them is `poll_status`. The example belongs to List Federation Issuers, called with `GET /v1/organizations/federation_issuers`.